Decisions stay with the advisor in Anthropic's plugin for financial advisors. A skill can lay out options and surface data, but recommending or executing a trade is ruled out. Drafting a CRM note, a task or a message to a client is allowed, provided the skill stops and asks for approval before anything leaves the session for an external system. Both limits appear among the design rules in CONTRIBUTING.md of Claude for Financial Advisors.